**Q: There's a little "(+3)" beside one of the rows under my prompt box in Claude Code. What is that number telling me?**

You're looking at the subagent panel, which sits below the prompt input in the terminal. Subagents can spawn subagents of their own, and Claude Code displays these nested subagents there as a tree. Any row that still has descendants in the panel is marked with a `(+N)` count, so `(+3)` means that subagent has three descendants in the panel.

Open the row to see that subagent's siblings and its direct children, along with a path back to `main`, the main conversation.